**`document_index` and `document_title` in Claude API citations**

The fields `document_index` and `document_title` appear in citations returned by the Claude API when the citations feature is enabled. `document_index` tells you which document Claude is referencing, and it is useful when you provide multiple documents. `document_title` repeats the title you assigned to that document in its `title` field. A document block sent with `"title": "earth.pdf"`, for instance, is cited with the document title `earth.pdf`.